Poking around a session for a hotel housekeeping scheduler, an engineer finds no GitHub token anywhere in the container, yet the agent's `git push` went through. The engineer had planned to add a setup step that writes credentials into git's configuration.

Claude Managed Agents makes that step unnecessary for a repository attached as a `github_repository` resource. Requests against the attached repository, namely `git pull`, `git push` and GitHub REST calls, are routed through an Anthropic-side git proxy. The proxy injects the resource's `authorization_token` only after the request has left the sandbox, which explains why the container holds no copy.

The engineer supplies the token once, in the resource entry at session creation, and the agent runs plain `git` commands through the `bash` tool. The proxy is separate from GitHub MCP tools, which authenticate with a credential stored in a vault.